Wanting extra safety, the author of a locksmith-training quiz app listed her backup models twice: once in the SDK component that retries declined questions, and once in the request body. Every call then failed on her own machine.

That component is the client-side refusal fallback middleware, a beta feature of the Claude SDKs. The duplication is tempting because each entry in the middleware's list is shaped exactly like an entry of the `fallbacks` request parameter, for example `{"model": "claude-sonnet-5-6"}`. The shared shape doesn't mean both can be used together. A request that sets `fallbacks` and is handled by the middleware makes the SDK raise an error, and nothing goes out to the API.

The fix is to delete `fallbacks` from the request and keep the entries in the middleware's fallback list only.